**Q: I'm sketching multi-model designs on the Claude API to cut spend. Which ones have evidence behind them?**

Exactly two shapes have been measured in which two Claude models can beat one. The **advisor** has a cheaper executor run the loop and consult a frontier model on hard decisions. The **orchestrator** has a frontier model plan and delegate bulk work to cheaper workers. Each wins only under specific conditions, and adopting either is an architecture change that needs to be validated as one.

Watch for one more cost. Any design that routes a single conversation between models inherits the model-switch penalties: the prompt cache starts cold after the switch, and where the new model cannot read the old model's thinking blocks, the conversation continues without that reasoning.